**Responding to failed pipelines and unexpected KPI moves**

An unexpected KPI movement at Anthropic prompts candidate explanations (a holiday effect, for instance, or a change in upstream data) that are then checked automatically. A pipeline failure sets off an investigation, a drafted fix and a ping to whoever is on call. Claude does this work through what Anthropic's data team calls observability loops, automated monitoring tasks the team set up with Claude Tag in Slack and described on August 13, 2026.